The Anthropic account team is the contact for setting up Enterprise Frontier Safeguards (EFS, in beta) on Google Cloud's Agent Platform. It provides both access and the setup guide. An organization without an account team contacts the Anthropic sales team at https://claude.com/contact-sales instead. One piece of information has to come first: the customer tells the team if data retention or data sharing is on for any Claude model in its projects.